A matching email address isn't always enough to let someone into an account, since the match can call for a login first. It's also the second lookup, tried after `sub`. Before either, your connector's authorization server checks `iss` on the callback, trades the code for tokens and validates the ID token. Should login reset the session, Claude's saved authorization request has to move over to the new one. Together, these actions sign the person in during sign-up with Claude from a connector, a Beta Service.